A tech lead at a real estate firm has prompts scattered across application code, tool descriptions and configuration files, and no time to reread them all before switching to a newer Claude model. Anthropic added a command to the claude-api skill for this job. In Claude Code, she runs it against her prompts, skills or tool descriptions:

```
/claude-api prompt-audit
```

The command watches out for prompting anti-patterns, instructions and settings that hobble frontier Claude models and can inadvertently increase costs. These include verification rituals, emphasis boosters, scratchpad scaffolds, stale examples, contradictory rules and dated configuration. The audit covers anything in the working directory. That includes application code that calls the Claude API as well as Claude Code's own configuration, such as CLAUDE.md or skills.